**My own "deploy" tool ran with no confirmation step. Bug?**

The agent toolset on my Claude Managed Agents agent uses `BetaManagedAgentsAutoPolicy`, so I expected the deploy tool I defined myself to be gated too. C# SDK.

**Answer.** That's the expected behavior. A custom tool, meaning one you define with `BetaManagedAgentsCustomToolParams`, runs without approval unless you set a `PermissionPolicy` on that tool itself. The `auto` policy you configured belongs to the agent toolset (`BetaManagedAgentsAgentToolset20260401Params`), and your deploy tool has no policy of its own.

To get an approval step before a deploy, set `PermissionPolicy` on the custom tool's definition. Check every other custom tool on the agent as well, since each one without its own policy also runs unapproved. Managed Agents is a beta feature, reached through `client.Beta`.